# Questions and Answers on Authorship and Copyright in the Anthropic Terraform CLA v2.2

The answers below describe the Individual Contributor License Agreement (CLA) v2.2 for the Anthropic Terraform project of Anthropic, PBC.

**Does a small edit to existing material count as a Contribution?**
It can. The agreement defines a Contribution as any original work of authorship, and it names modifications or additions to an existing work as included. The work must be intentionally submitted to Anthropic, PBC for inclusion in, or documentation of, a product that Anthropic owns or manages, which the agreement calls the "Work."

**What may Anthropic do with a Contribution under copyright?**
Section 2 lets Anthropic, PBC and recipients of software it distributes reproduce, prepare derivative works of, publicly display, publicly perform, sublicense and distribute the contributions and those derivative works. The copyright license is perpetual, worldwide, non-exclusive, no-charge, royalty-free and irrevocable.

**Can contributors still use their own work elsewhere?**
Yes. The agreement states that it does not change a contributor's rights to use their own contributions for any other purpose. It presents itself as protection for the contributor and also for Anthropic, PBC and its users.

**Must the contributor be the author?**
Section 5 has the contributor represent that each Contribution is their original creation. Submissions made on behalf of others are handled by section 7.

**What has to be disclosed?**
Also under section 5, contributors represent that their submissions give complete details of any third-party license or other restriction associated with any part of the Contribution. Related patents and trademarks are named as examples. The representation extends to restrictions of which the contributor is personally aware.